**Retrospective: why our token forecast for the test generator ran low**

*Background.* Our test generator asks Claude to write unit tests. Each Messages API request carries two tools: the text editor tool (`text_editor_20250728`), which lets Claude view and edit files, and the bash tool, which runs shell commands. Requests were split between Claude Sonnet 4.6 and Claude Mythos Preview.

*What went wrong.* The forecast contained two errors, and both understated input tokens.

The first was a single overhead constant. The text editor tool follows the same pricing structure as other Claude tools: standard input and output token prices for the model in use, plus additional input tokens for the tool on top of the base tokens. We entered 745 for that addition everywhere. The figure is correct for Claude 4.6 and earlier models, which covers Claude Sonnet 4.6. The identical tool version needs 974 additional input tokens on Claude 4.7 and later models. Claude Mythos Preview has no version number in its name, and we filed it with the older group by guesswork. It belongs with Claude 4.7 and later at 974, so each of its requests was undercounted by 229 tokens.

The second error was an omission. The spreadsheet had a row for the text editor tool and none for the bash tool. Combining the text editor tool with other Claude tools is supported, but the additional token usage of all tools included in the request has to be accounted for.

*Changes made.* The forecast now stores overhead per model and per tool. Adding a model to the router also triggers a check that the tool version matches that model, which is the other requirement when tools are combined.